**Quiet channel, barely any posts lately. `summarize-channel` is meant to just tell me that, correct?**

Correct, and it is meant to add one detail. The last step of the `summarize-channel` command, from the partner-built Slack plugin in Anthropic's GitHub repository anthropics/knowledge-work-plugins, covers this case: "If the channel has very little recent activity, say so and note the last time a message was posted." Claude is thus instructed to report two things for such a channel, namely that activity is low and when the most recent message appeared. The command does not set a numeric threshold for what counts as very little recent activity.